**Shortest possible mail config for risk detection alerts on self-hosted Claude Managed Agents?**

Three settings: the SMTP server, the sender and the list of addresses that receive the alerts.

```yaml
mail:
  host: smtp.example.com
  from: cma-server@example.com
  recipients:
    - alerts@example.com
```

`mail.host`, `mail.from` and `mail.recipients` are all required, and none has a default. Don't trim this block further: once any `mail` setting other than `mail.password` is present, the server doesn't start unless all three are set. This minimal form suits an SMTP server that needs no sign-in and offers STARTTLS on the default port, `587`. If it requires sign-in, add `mail.username` and supply `CMA_MAIL__PASSWORD` in the environment. Add `console.url` if the alerts should include a link.